The Admin API on Claude Platform handles three actions for a customer-owned bucket in Enterprise Frontier Safeguards (EFS, in beta): it registers the bucket, activates it, and attaches it. This is an alternative to connecting the bucket, its key, and its roles in the Claude Console. It does not remove the Console from the process, since the setup file still comes from the Claude Console.